Marisol, a backend engineer at a tutoring startup, has been asked to write a C++ program that sits on a Linux server and takes part in the company's video lessons. She works with Claude and would like guidance for that platform without reading a whole documentation tree first.

Anthropic's knowledge-work-plugins GitHub repository has a Zoom plugin in its `partner-built` folder. It is a Claude plugin for planning, building and debugging Zoom integrations, and it is installed as a local Claude plugin. One of its skills, named `video-sdk/linux`, matches her job. The skill gives guidance for developing with the Zoom Video SDK on Linux, and its description names the ground it covers: C++ integration for video sessions, raw audio/video capture, screen sharing, recording and real-time communication. The file lives at `partner-built/zoom-plugin/skills/video-sdk/linux/linux.md`.